An app that edits a Zoom whiteboard's basic information, or deletes a whiteboard, can find both operations under one classic OAuth scope. According to the classic scopes reference in the Zoom plugin for Claude (a partner-built plugin in anthropics/knowledge-work-plugins), the APIs named Delete a whiteboard and Update whiteboard basic information are the pair tied to `whiteboard:write:admin`. That scope has no other associated APIs in the listing.